Up to 100 requests per minute is the rate that one Reddit plugin for Claude Desktop advertises, and the figure applies with authentication. The claim comes from the plugin's own listing in the Claude marketplace on claude.com, which calls it rate limit optimized. The plugin in question is Reddit MCP Buddy.